In the Claude marketplace, a plugin whose developer has had their identity verified by Anthropic carries the developer tier Verified. One plugin listed at that tier sits in both the Engineering and Code categories and provides Claude with Swift code intelligence through SourceKit-LSP. Its name in the marketplace is Swift LSP.